**Q: My endpoint is a drop in blood pressure, and I'm not much of a statistician. What numbers will the clinical-trial-protocol skill want from me, and do I have to come up with them cold?**

A mean reduction in blood pressure is a continuous endpoint, so Step 4 of Anthropic's clinical-trial-protocol skill has Claude ask three things: the expected effect size (the mean difference between groups, as a number), the expected standard deviation, and whether the design is superiority (better than control, the default) or non-inferiority (not worse than control). For the first two, you see suggested values based on similar trials found in the skill's Phase 1, which you confirm or replace. The skill's example suggestions read "5 mmHg reduction expected" and "Standard deviation typically 15 mmHg".